**Three of us are drafting a proposal and want Claude's help. I assume only one person can work with Claude on the text and the others have to wait for a copy?**

That isn't necessary. Claude Docs is the kind of Claude artifact best suited to a document that you, your teammates and Claude all write in at the same time. It is one of the named kinds of artifacts that Claude has for common work, alongside others such as Claude Slides for decks and Claude Design for designs. For a jointly written proposal, ask for a Claude Doc in your request, or describe the shared writing job and let Claude choose the kind that fits.